**`tccutil reset Microphone` with no bundle ID**

`tccutil reset Microphone`, run without a bundle ID (the identifier of a single app), revokes microphone access from every app on the Mac, including apps like Zoom or Slack. macOS accepts this form, and it can be used when fixing Claude Code voice dictation, but each app then has to re-request access the next time it is used. Don't run it during an active call.

```
tccutil reset Microphone
```

Adding an identifier, as in `tccutil reset Microphone com.apple.Terminal`, aims the reset at that one terminal.